The checklist at an online furniture retailer seemed complete: the flagged returns agent had been corrected, and each of its sessions had been handled. Then a developer mentioned that the mobile app's backend asks for one specific version of the agent, the version from before the correction.

That reference needs attention too. After applying a fix to a Claude Managed Agents agent that risk detection flagged, the administrator also updates any coordinators and clients that pin the agent's old version, meaning that they are fixed to it. Here the backend is such a client, so the team updates it. They also check whether any coordinator pins the old version and update that in the same pass.